An old data pipeline at a research lab has been retired, yet the account it ran under still belongs to one of the lab's Anthropic workspaces. Amara, who maintains the lab's tooling in Rust, wants to inspect that one entry and then detach it.

In the Anthropic Rust SDK, the beta resource `client.beta().organization().workspaces().service_accounts()` works on a single service account inside a workspace. The path names both: `/v1/organizations/workspaces/{workspace_id}/service_accounts/{service_account_id}`.

- `retrieve(ServiceAccountRetrieveParams)` sends `GET` and returns `BetaServiceAccountWorkspaceMember`.
- `update(ServiceAccountUpdateParams)` sends `POST` and also returns `BetaServiceAccountWorkspaceMember`.
- `remove(ServiceAccountRemoveParams)` sends `DELETE` and returns `ServiceAccountRemoveResponse`.

Each type is what awaiting the call produces. Amara uses `retrieve` for the inspection and `remove` to take the account out of the workspace. Had she wanted to keep the membership and change it, `update` would be the call.